Speed and scale went to Haiku, the workhorse default role to Sonnet 5, everyday complex tasks to Opus 4.8, and frontier reasoning along with long-horizon agentic work to Fable 5. Anthropic set out this assignment of jobs to Claude models when it said the lineup was wider than it had ever been. The description introduced its on-demand webinar, "Building on the Claude Platform: Claude Fable 5 and model orchestration patterns."